**Decision guide: which Claude offering on Google Cloud to choose**

Google Cloud customers have two ways to build with Claude. The names differ only in the words in parentheses: Claude Models on Google Cloud (Anthropic managed) and Claude Models on Google Cloud (Google managed). The questions below follow the guidance that Anthropic published on October 22, 2026.

**1. Which company needs to be the data processor?**
On the Anthropic managed offering, Anthropic operates the service and acts as the data processor. On the Google managed offering, Google holds that role. Anthropic says the Google managed offering remains the best choice when a customer needs Google Cloud as the data processor.

**2. Are there strict regional data residency requirements?**
Anthropic points customers with such requirements to the Google managed offering. For reference, the Anthropic managed offering was available with US and Global endpoints at the time of its general availability announcement on October 22, 2026.

**3. Are native Google Cloud integrations wanted?**
Customers who want integrations like Model Armor or Agent Engine are, according to Anthropic, best served by the Google managed offering.

**4. Is early and complete feature access the priority?**
The Anthropic managed offering is built for customers who want day zero access to all beta and generally available Claude Platform features. Anthropic calls it best for those who want full Claude Platform feature parity, accessed through Google Cloud.

| Priority | Offering that Anthropic recommends |
|---|---|
| Google Cloud as data processor | Google managed |
| Strict regional data residency | Google managed |
| Model Armor or Agent Engine | Google managed |
| Day zero access to betas and generally available features | Anthropic managed |
| Full Claude Platform feature parity | Anthropic managed |